**Q: As far as I know, anyone building an MCP host has to write their own tool search from scratch. Still true?**

Not necessarily. Some model providers already offer built-in tool search. OpenAI and Anthropic, for example, support it natively, and for other providers you should check their documentation for an equivalent. When it is available, you may prefer the platform's tool search over a custom implementation in your Model Context Protocol (MCP) host.

Building your own makes sense in two cases:

- Your provider doesn't offer tool search.
- You need specialized retrieval logic, such as domain-specific ranking or access-control filtering.

Tool search is the retrieval step in progressive discovery, the pattern in which a host loads tool definitions into the model's context only as needed instead of all at once.